What does a class need so that the Claude PHP SDK treats it as a structured outputs model, meaning a definition of the JSON schema for Claude's reply? It needs one `implements` clause on the declaration and one `use` statement in the body. A nested class carries the same pair:

```php
use Anthropic\Lib\Concerns\StructuredOutputModelTrait;
use Anthropic\Lib\Contracts\StructuredOutputModel;

class Venue implements StructuredOutputModel
{
    use StructuredOutputModelTrait;
    public string $city;
}

class Concert implements StructuredOutputModel
{
    use StructuredOutputModelTrait;
    public Venue $venue;
}
```

The interface is `StructuredOutputModel` and the trait is `StructuredOutputModelTrait`. A property typed as a class implementing that interface maps to a nested object.